**What a legal notice on a Claude-generated summary should say**

A disclaimer or legal notice for summaries produced with the Claude API should make two things clear: AI generated the summaries, and legal professionals should review them. The reason is liability. Errors in a legal summary could expose the deploying organization or its clients to legal liability, so the team needs to understand the legal implications of such errors. Providing the notice is one of the considerations for moving a Claude legal summarization solution into production.